**Code review: `extract()` inside a loop in an MCP code-mode script (TypeScript)**

Context: this Model Context Protocol (MCP) host uses programmatic tool calling, in which the model writes a script against typed functions and a sandbox executes it. The Logging server's tool has no `outputSchema`, so the host exposes `extract(value, ExpectedType)`, a helper that asks a small model to coerce a value into a type. The change under review:

```typescript
for (const log of logs.entries) {
  const entry = await extract(log, LogEntry);
  await ticketing_createIssue({
    title: `Error: ${entry.message}`,
    priority: "high",
  });
}
```

**1. The helper is in a loop.** `extract` is meant for single-shot calls outside loops, and every call adds latency.

**2. The result goes unchecked.** The small model, for example Claude Haiku or Gemini Flash, can hallucinate or drop fields. Validate against `ExpectedType` before use.

**3. Confirm the routing.** The helper must be host-brokered through the same stub-interception path as MCP tool calls, so that the sandbox never opens a network connection itself.

**4. Prefer a simpler route.** Type the return as `any` or `string` and handle the unstructured output downstream. The real fix is asking the server's authors to add `outputSchema`, from which the host can generate a precise return type such as `Promise<{ entries: LogEntry[] }>` for `logging_getLogs`.

**5. Duplicates get tickets.** The task calls for one ticket per unique error from the past hour. Fetch with `await logging_getLogs({ level: "error", since: Date.now() - 3600000 })`, deduplicate with a `Map` in the sandbox, call `ticketing_createIssue` once per unique error, and finish with one `console.log` summary.